Four tools sharing the prefix `ZohoMCP_` appear together under one plugin in the Claude marketplace. Two of them begin their action with "get": `ZohoMCP_getFeatures` and `ZohoMCP_getSchema`. The remaining two are `ZohoMCP_executeTool` and `ZohoMCP_listTools`. The plugin that lists this set is Catalyst by Zoho, whose tagline is "Build, deploy and host apps."